**Where each declaration goes when a channel replies and relays permissions**

A Claude Code channel that forwards messages to Claude, lets Claude answer, and passes permission prompts to a remote approver declares three things, and they don't all sit at the same depth. The two keys that begin with `claude/channel` are nested inside `experimental`. The declaration for the reply tool, `tools`, goes one level up, directly under `capabilities`. The TypeScript below uses `@modelcontextprotocol/sdk`. Note that channels are a research preview feature, and a Team or Enterprise organization must enable them explicitly.

```ts
const mcp = new Server(
  { name: 'webhook', version: '0.0.1' },
  {
    capabilities: {
      experimental: {
        'claude/channel': {},
        'claude/channel/permission': {},
      },
      tools: {},
    },
  },
)
```